**Timeline of a Zoom Video SDK Web Session**

The Zoom plugin for Claude includes a Video SDK Web preflight runbook that sets out the order in which a Video SDK Web app should do its work. The stages below follow that runbook.

**Before joining.** The app's SDK Key and Secret live on the server. The session token is a JWT (JSON Web Token) that the backend generates. Three session fields must be settled ahead of the join: `sessionName`, `userName` and the role type.

**Step 1.** The app initializes the SDK client/context and registers its event listeners. Listener registration belongs to this first step, ahead of the token and the join.

**Step 2.** The session token is generated or fetched from the backend.

**Step 3.** The app joins the session and establishes media streams.

**Step 4.** While the session is active, the app handles participant, media and control events. The runbook gives three rules for event and state handling. Participant state is keyed by user/session IDs. Subscribe and unsubscribe transitions are reconciled for video, audio and share streams. Reconnect events and device-change events are treated as first-class state transitions.

**At the end.** The app leaves or ends the session and releases its helper and client resources. It also removes its listeners, so that a later rejoin does not produce duplicate callbacks.

**Before a deployment update.** The runbook says to re-check SDK version compatibility.